TOKEN_ERROR (`3265`) is the Zoom Meeting SDK for Web error for failed token validation, and TOKEN_ERROR_ALT (`3623`) is its alternate, handled the same way. The Zoom plugin for Claude, in its error-code reference, advises checking the format and expiry of the ZAK or OBF token; these tokens are passed in the `zak` and `obfToken` join parameters. A related authentication error, NO_PERMISSION (`3713`), means insufficient permissions, and the advice there is to verify account permissions and scopes.